**Q: No effort value in my Messages API request. What level do I get?**

Either `medium` or `high`, depending on the model. Effort is the setting that governs how many tokens Claude spends on a response, and four models run at `medium` when it is absent:

- Claude Opus 5.6
- Claude Opus 5.5
- Claude Sonnet 5.6
- Claude Haiku 5.5

All remaining models that support effort fall back to `high`. Claude Fable 5.2, Claude Opus 5 and Claude Sonnet 5.5 belong to that group, for example. These defaults describe the Messages API; Managed Agents has a default that differs for some models. To override the default, set `output_config.effort` on the request.